Your learning management system tracks staff training, and you'd like Anthropic's courses on Claude to appear there too, showing who took each one and who finished it. Those courses live in Claude Academy, and the data comes from the enrollments endpoint of the Admin API, which lists every member-and-course record that counts toward your organization. Check eligibility first. You need to be a Claude Enterprise organization, and HIPAA readiness must not be enabled for it.